**Dreams and how to look one up in the Claude API**

A dream, in the Claude API's Dreams API, is an asynchronous job. It takes a memory store and past sessions as its reading material and produces a reorganized version of that memory store. Because the work happens asynchronously, an application needs a way to check on a job, and the Get a Dream endpoint provides it: `GET /v1/dreams/{dream_id}` fetches one dream by its ID. The response tells you the dream's status, which memory store holds its output, and how many tokens it used. A program that polls a running dream calls this endpoint.

Where the reorganized content lands depends on a setting named `output_behavior`. Unless told otherwise, a dream puts its result in a new memory store, and the input memory store stays as it was. When `output_behavior` is set to `update_existing`, the dream writes into the input memory store instead.

Archiving does not hide a dream from this endpoint. `GET /v1/dreams/{dream_id}` returns archived dreams too, so the same call serves for jobs that have been archived and jobs that have not.

One caution applies to everything above. The Dreams API is in research preview, which means that its request and response shapes are volatile. They may change without the deprecation period that stable endpoints receive.